# Blocked and working techniques in an MCP-app widget

An MCP-app widget is interactive UI, such as a form or picker, that an MCP server renders inline in chat. The `build-mcp-app` skill in Anthropic's `mcp-server-dev` plugin explains that the host (Claude Desktop or claude.ai) runs each widget inside a sandboxed `<iframe>`, where sandbox and Content Security Policy (CSP) attributes limit what it can do. According to the skill's iframe-sandbox reference, every problem on its list was seen failing as a silent blank iframe until the fix went in, and the error showed up only in the iframe's own devtools console, not the host's.

| Goal | What fails | Why | What works |
|---|---|---|---|
| Load the SDK code | Loading through esm.sh leaves a blank rectangle with no error | CSP `script-src` stops esm.sh from fetching transitive `@modelcontextprotocol/sdk` dependencies | Inlining the `ext-apps/app-with-deps` bundle into the HTML |
| Open a link | `window.open()` and `<a target="_blank">` | The sandbox lacks `allow-popups` | `app.openLink({ url })` |
| Show a remote picture | External `<img src>` | CSP `img-src` defaults plus referrer hotlink blocking | Fetching server-side and sending a `data:` URL in the tool result payload |
| Await at module level | Top-level `await` throws | Older iframe contexts | Wrapping the module body in an async IIFE (immediately invoked function expression) |

The link case contrasts most directly in code:

```js
// ✗ blocked
window.open(url, "_blank");

// ✓ host-mediated
await app.openLink({ url });
```

Anchor elements need their click intercepted with `e.preventDefault()` before the URL is passed to `app.openLink`. For images, the server's tool handler does the fetching, and any URL that stays un-inlined gets `referrerpolicy="no-referrer"` on its `<img>` as a fallback.